After three rewrites of the format instructions, the developer of a dog grooming booking app still wants steadier output from a Claude ticket classifier. The prompt explains the format but never demonstrates it.

The missing piece is few-shot prompting: including a few worked examples in the prompt. Examples illustrate how the output should be formatted, which improves accuracy and consistency. Each one in Anthropic's ticket routing prompt pairs a sample `<request>` with its expected output, a one-sentence summary followed by the intent label:

```text
<request>Hello! I had high-speed fiber internet installed on Saturday and my installer, Kevin, was absolutely fantastic! Where can I send my positive review? Thanks for your help!</request>

<summary>The user seeks information in order to leave positive feedback.</summary>
<intent>Support, Feedback, Complaint</intent>
```

For the grooming app, the developer writes pairs in the same shape, with requests about appointments and refunds, and adds them to the Claude API prompt.